Two lines of Python with the Anthropic SDK turn an output of Claude's code execution tool, or of a skill, into a local file through the Files API:

```python
file_content = client.files.download(file_id)

file_content.write_to_file("downloaded_file.txt")
```

The first line fetches the content and the second saves it under the name you give. This works for generated files and not for your own uploads. The `file_id` value comes from the Messages response in which the file was created, where it sits in a `bash_code_execution_tool_result` content block.